**How Claude reports on the origins that an MCP App declares**

An MCP App can embed a website in an `<iframe>` inside its view, a rendered instance of the app's UI in Claude. The developer declares the site's origin in `frameDomains`, and Claude has to allow that origin for the connector before the site loads. Claude's account of what it did with the declared origins appears in the developer console, in a line that starts with `[mcp-ext-apps-host]` and names `frameDomains`.

Silence proves nothing here. When the console holds no such line, a developer should not take that as a sign that Claude allowed the origin.

For a custom connector, meaning one that a user adds to Claude by URL, the wording of the line separates two situations. Embedded sites for custom connectors are available to a limited set of organizations and not in every conversation, so the distinction matters.

The first wording is `was opened without the sites its resource declares`. It shows that embedded sites are available for the connector in that conversation. The view went without its sites for one of two reasons: the origins weren't allowed, or they didn't pass Claude's own check.

The second wording is `Not among the sites that Claude allows this connector to show`. It also has two readings. Embedded sites may not be available for custom connectors where the view opened, or the connector may not count as custom.

Other console output can distract from this line. Errors like `Unrecognized Content-Security-Policy directive 'webrtc'.` originate in Claude's own frames, and a developer debugging an embedded site can disregard them.